**Does Claude Tag only ever respond when someone tags it? I figured that was the whole point of the name.**

Claude Tag can be allowed to do more than answer tags. There are three ways to let it act more on its own: it can reply without being tagged, it can repeat tasks on a schedule, and it can look after something ongoing. The recommended time to allow these is once its results on a kind of task are reliably good. Until then, give Claude and yourself ways to check the work, and extend trust a step at a time as the results justify it.